**How a Claude voice assistant is staged, and where the time goes**

The Claude Cookbook notebook "Low latency voice assistant with ElevenLabs", published November 24, 2025, builds a spoken assistant in Python from three stages. ElevenLabs speech-to-text (STT) turns the user's audio into a transcript. Claude reads that transcript and writes a reply. ElevenLabs text-to-speech (TTS) then speaks the reply aloud. The notebook times each stage and relies on Claude's streaming API to keep latency down.

*Listening.* Transcription uses the ElevenLabs model `scribe_v1` through `elevenlabs_client.speech_to_text.convert(file=audio_data, model_id="scribe_v1")`, and the words come back in `transcription.text`. The short clip "Hello, Claude." took 0.54 seconds in the notebook's sample run.

*Answering.* The model is `claude-haiku-5-5`, called with `output_config={"effort": "low"}` and `max_tokens=1000`. The notebook picks this combination to get replies that are both fast and high in quality. With `messages.create`, the complete reply arrived after 1.03 seconds. With `messages.stream`, which delivers the text piece by piece, the first token arrived after 0.71 seconds, roughly 31% sooner. The gain is in perceived latency, because output starts appearing earlier.

*Speaking.* The same idea applies to audio. Calling `elevenlabs_client.text_to_speech.stream` with the model `eleven_turbo_v2_5` yields audio in chunks, which shortens the silence before the voice begins. The first chunk came after 0.39 seconds.

| Stage | Measured quantity | Sample run |
|---|---|---|
| STT (`scribe_v1`) | full transcription | 0.54 s |
| `claude-haiku-5-5`, non-streaming | full reply | 1.03 s |
| `claude-haiku-5-5`, streaming | first token | 0.71 s |
| TTS (`eleven_turbo_v2_5`), streaming | first audio chunk | 0.39 s |

All four figures come from one sample run on a two-word greeting.